**Making one server's tools visible without a search step**

By default, Claude Code defers MCP tools, and Claude finds them through tool search when it needs them. Some servers have tools that Claude should see from the start, whatever value the `ENABLE_TOOL_SEARCH` environment variable holds. For those, add `"alwaysLoad": true` to the server's own configuration entry, and its tools go into context upfront. A server author can still keep an individual tool deferred with `"anthropic/alwaysLoad": false` in `_meta`; that works on v2.1.285 or later, for servers provided by a plugin, an Agent SDK application, or `--mcp-config`.